**Q: Need a starter regex for risky shell commands in a Claude Code mod's confirmation hook. Anything ready-made?**

This JavaScript pattern is a starting point:

```javascript
const RISKY = /\brm\s+-rf?\b|\bgit\s+reset\s+--hard\b|\bgit\s+push\b.*--force/
```

It matches `rm -r`, `rm -rf`, `git reset --hard`, and `git push` with `--force`. Use it in a `tool.call` hook registered with the matcher `{ tool: ['Bash', 'Monitor'] }`, since Claude can run shell commands with either tool. Let other commands through at the top of the hook, before you ask the user with `$.ui.ask`:

```javascript
if (!RISKY.test(e.command ?? '')) return next(e)
```

The pattern isn't exhaustive. It misses other spellings such as `git push -f`, and a command it misses goes on without the hook's question.